Before each release, Wei opens a pull request that she wants only humans to touch. Her routine has been to open it, wait for the agent's label to appear, and remove the label as fast as she can.

PR Steward, the agent that works on GitHub pull requests, can be kept off a pull request from the start. Wei includes this marker in the description when she opens the pull request:

```html
<!-- claude-pr-steward-disable -->
```

The timing is part of the instruction: the marker goes in at opening. It covers that pull request without any change to Wei's PR Steward settings.

If she later wants help with a merge conflict on the same pull request, she removes the marker first. After that she can start PR Steward by commenting `@claude steward` or adding the `claude-pr-steward-watching` label, both of which need write access.